**Q: I've switched to a Windows machine. The Claude Security scan agents are still sandboxed there, and I pass the same `--provider` flag, yes?**

No on both points. On Windows, a scan started with the `claude-security` command has no sandbox, and its agents run commands with your own access. The command line changes too: `--no-sandbox` takes the place of `--provider`.

```
claude-security --tui --no-sandbox
```

Here `--tui` shows the scan's progress full screen. The Claude Security plugin's TUI.md puts a warning about this ahead of its start steps and tells Windows users to read the trust model in SECURITY.md first, before running the scan.